Callers to a bank's support line are passed around before anyone helps them, and they have to explain themselves at each stop. The contact center manager wants people to land in the right place at once.

Anthropic's financial services guide to building autonomous AI agents calls its answer intelligent routing and resolution. The guide says it reduces support resolution times by understanding customer intent from first contact.

In this design, specialized Claude agents each handle a different service area, including account inquiries, disputes and loan applications. Amazon Connect routes each customer to the right agent immediately. Before a conversation begins, the system analyzes previous interactions, account status and real-time sentiment to provide comprehensive context. For the manager, that means a customer contesting a charge goes to the disputes agent, with the background already assembled.